A colleague has dropped a link to a recorded test run into the team chat with the comment "can someone look at this?" Diego, a junior developer on a recipe website, wants to paste the link to Claude and ask what the run shows.

The Cypress plugin for Claude has a skill for this called `cypress-cloud-mcp`. It answers questions about recorded Cypress Cloud data by using the tools of the Cypress Cloud MCP server. Two conditions decide when it applies: the Cypress Cloud MCP tools must be available, and the user must be asking about things such as Cypress Cloud runs or a run URL. Diego's link is a run URL, so the second condition is met. The first depends on those tools being available in his setup. The plugin also includes a Cypress Cloud connector that connects to `mcp.cypress.io`.